Grounding code generation in gathered API documentation is how Versori describes the method behind its plugin for Claude. Versori's label for this method is "research-first", and the code in question includes the type-safe TypeScript workflows that Claude can generate for data integrations on the Versori platform. The Claude marketplace plugin that takes this approach is Versori Skills.